# Decision Guide: Taking a PDF Apart from the Command Line

A PDF can be divided by page or mined for the images stored inside it. The pdf skill's REFERENCE.md in Anthropic's anthropics/skills repository assigns page work to qpdf and embedded-image work to `pdfimages`, a tool from poppler-utils. Pick the command by the output you want.

If the whole document should become several smaller files, use the qpdf split option, which REFERENCE.md gives for splitting into groups of pages:

```bash
qpdf --split-pages=3 input.pdf output_group_%02d.pdf
```

When only scattered pages of one document matter, list them as a complex range after `--pages`:

```bash
qpdf input.pdf --pages input.pdf 1,3-5,8,10-end -- extracted.pdf
```

For pages that come from several documents and belong in a single file, start with `--empty` and name each file followed by its pages:

```bash
qpdf --empty --pages doc1.pdf 1-3 doc2.pdf 5-7 doc3.pdf 2,4 -- combined.pdf
```

The choice among `pdfimages` options depends on how far you want to go. To learn about the images in a file while extracting none of them, run `pdfimages -list document.pdf`. To save the images in their original format, run `pdfimages -all document.pdf images/img`. To extract every embedded image with metadata, REFERENCE.md gives `pdfimages -j -p document.pdf page_images`.